How wide a cash forecast's confidence band should be depends on how unevenly customers pay. That unevenness, called payment variance, is measured as the standard deviation of payment lag over the last 6–12 payments. Alongside it sits mean payment lag, the average days between the invoice or transaction date and receipt. Both are computed per AR (accounts receivable) customer or per CSV income source by the cash-flow-snapshot skill in Anthropic's Small Business plugin.